**Per-case scores and two-stage means on a hand-built hillclimb page**

The builder's score file, `trajectory/scores.tsv`, provides the per-case scores for any results page written by hand alongside `report.html` in the `claude-api` skill's hillclimb tooling. If neither `node` nor `bun` is available to run the builder, the same scores are computed the same way from `results.jsonl`. Means follow the builder's method in two stages. Each case is first averaged over its reps (repeated runs) whose status is ok, and those case averages are then averaged across all cases. Following both rules keeps the page in agreement with `report.html`.